**Example: calls in early responses, none in the last**

Picture a turn made of three responses. The first two pause and each contains a complete client tool call, and the third ends the turn with no call in it. Code that reads only the third response finds nothing to run. The right set is both earlier calls, because calls are gathered from all responses of the turn, with skipped calls excluded. This is how the Claude API's Resumable Messages beta works when the final `stop_reason` is `tool_use`.